Split-endpoint configuration is the MCP Tunnels (private beta) approach for an OAuth server behind a source IP allowlist, when allowlisting Anthropic's egress IP ranges is unwanted. The backend-to-backend calls that Claude's backend makes, namely discovery, client registration and token exchange, travel through the tunnel. The browser-facing `/authorize` endpoint stays on the existing allowlisted hostname. Claude reads `authorization_endpoint` from the discovery metadata and redirects the user's browser to it, so Claude never needs to reach that URL itself.